**Different user messages for "slow down" and "service busy"**

*My little Python chat app uses the Claude API. I'd love to show one notice when we've sent too many requests and another when the API itself is swamped. Do I need two separate try blocks?*

One `except` clause covers both. Catch `anthropic.APIStatusError` and look at its `.type`, the API's error type string:

```python
try:
    msg = client.messages.create(...)
except anthropic.APIStatusError as e:
    if e.type == "rate_limit_error":
        ...  # rate limiting notice
    elif e.type == "overloaded_error":
        ...  # overload notice
```

`rate_limit_error` is the 429 case and `overloaded_error` is the 529 case, where the API is temporarily overloaded. A 429 can also come from a monthly spend cap, and that kind isn't retryable. Network failures raise `anthropic.APIConnectionError`, which this clause does not catch.